Margin notes are the tricky part for an app that transcribes annotated theater scripts. Its crop step sometimes crashes on notes at the paper's edge, and the developer suspects a missing shift in the conversion from Claude's coordinates to the original scan.

No shift is needed. Claude pads images only along the bottom and right edges, so the origin `(0, 0)` stays at the top-left corner, and an independent linear scale on each axis is sufficient. What edge cases need is clamping: a returned point can fall slightly outside the image, so limit it to the resized dimensions before rescaling. In Python, for a 1075x1520 scan that a standard-resolution-tier model processes at 924x1307:

```python
resized_w, resized_h = 924, 1307
x = min(max(x, 0), resized_w)
y = min(max(y, 0), resized_h)
original_x, original_y = x / resized_w * 1075, y / resized_h * 1520
```

Divide by the resized dimensions, never the padded ones.